Deleting a one-value `Type` from a Go literal can leave the braces empty, when `Type` was the struct's only field. Claude API Go SDK v2 (API version `2026-10-21`) accepts that form inside a union, as a pointer to the empty struct:

```go
OfAlwaysAllow: &anthropic.BetaManagedAgentsAlwaysAllowPolicyParam{}
```

The SDK also added a constructor for each struct in this position. For the beta always-allow policy shown above, its name is `NewBetaManagedAgentsAlwaysAllowPolicyParam()`.